Every month a contracts administrator updates records by hand so that each agreement shows the right stage, and the chore eats her week. She wanted to know whether another company had automated it. Cooke, the seafood company founded in 1985 in Blacks Harbour, New Brunswick, has. According to Anthropic's August 20, 2026 article on monday.com, Claude automates the reporting and data preparation that keep Cooke's lifecycle workflows accurate across 130 contracts. The article describes this as upkeep work that used to be tedious and manual. Cooke runs contract management on Claude and monday.com together, so the automation covers the two parts the administrator found most draining: preparing the data and producing the reports that keep those workflows correct.